Campaigns on Google Ads, Meta and TikTok Ads can be handled from a Claude chat through a marketing agent offered in the Claude marketplace. The agent's paid ads work has two parts: analyzing performance and, when requested, launching, managing and optimizing campaigns. These capabilities are described in the marketplace listing for the plugin that provides the agent, Helena by Enrich Labs.